**When a well-formed request is still rejected: context rules for `fallbacks`**

Many 400 `invalid_request_error` responses about server-side fallback, the Claude Platform beta that retries refused requests on another model, concern the contents of the `fallbacks` field, such as a duplicate model or more than three entries. Three other rejections depend on context: how the request is submitted, where it is sent, and what its history holds.

The first context is the batch. A batch accepts no `fallbacks` at all, and a single request that sets the field brings down the whole submission. The message identifies that request by position and by `custom_id`:

```text
requests[{index}] (custom_id='{custom_id}'): The `fallbacks` parameter is not supported for batch requests.
```

Deleting the field from the batch's requests clears the error. Any batch request that is later refused must be retried by the developer's own code.

The second context is the platform. Microsoft Foundry does not offer server-side fallback, and it answers a request that sets the field as follows, calling itself Azure AI Foundry:

```text
The `fallbacks` parameter is not supported for Azure AI Foundry requests.
```

An application on Microsoft Foundry relies on client-side fallback or on its own retry logic to deal with refusals.

The third context is the conversation. A response in which a model declined and another took over can contain a `fallback` block, and that block travels in the history of later turns. The API accepts it only when the request carries a `server-side-fallback` beta such as `server-side-fallback-2026-07-01`. Omitting the beta on any later request produces a 400 error on the block.

The remedies differ in direction: batches and Microsoft Foundry call for removing `fallbacks`, while a history with a `fallback` block calls for keeping the beta.